Two teams at a freight company share one Claude API organization. Dispatch runs a driver chat on Claude Opus 5.5, and the warehouse team is adding a picking assistant on Claude Opus 5.6. Both want low-delay replies, and the capacity spreadsheet gives each model its own allowance.

The spreadsheet needs a single row. Both teams would use fast mode (`speed: "fast"`), and on platforms where both models have fast mode, Claude Opus 5.6 and Claude Opus 5.5 share one fast mode rate limit. Warehouse traffic therefore uses capacity that dispatch also draws on. Add the two workloads together and compare the total with the limit on the Claude Console's Rate limits page (`platform.claude.com/spending/rate-limits`). Going over returns a 429 error with a `retry-after` header. Fast mode isn't available on Claude Platform on AWS.